**After oncall-kit validation runs, where do the results end up, and is it just a score sheet?**

It holds more than scores. Phase 3 (Validate) of the `oncall-setup` skill in Anthropic's oncall-kit writes the file `eval/replay-results.md`, which records how Claude's replayed diagnoses of held-out incidents were graded. The file contains the grade table and a link for each incident. For every diagnosis graded wrong (❌) or harmful (🚫), it also contains the playbook change that would have prevented the miss, written as a proposed diff. Harmful means that the diagnosis would have misdirected mitigation or paged wrongly.